# How a self-hosted Claude Code session gets its configuration

In a self-hosted environment (public beta on Team and Enterprise plans), a runner process on your Linux or macOS host starts Claude Code cloud sessions. Each session's configuration comes from several layers.

**The user-level baseline.** When the runner starts, it captures one snapshot of the host's `~/.claude/`. Every session then receives a config directory of its own, filled from that snapshot: `settings.json`, `CLAUDE.md`, hooks, agents, commands and skills. Because the capture happens once, later edits on the host wait for a runner restart.

**Choosing the seed.** The environment variable `SELF_HOSTED_RUNNER_HOST_CONFIG_DIR` names another path to seed from. An empty directory turns seeding off. The directory in this example is a placeholder, as is `<writable-dir>`:

```bash
SELF_HOSTED_RUNNER_HOST_CONFIG_DIR=/etc/claude/seed \
  claude self-hosted-runner --environment-secret-file /etc/claude/environment-secret --base-dir '<writable-dir>'
```

**Project settings.** A `.claude/settings.json` committed to the repository layers over the baseline, provided the session is not a project thread. With several repositories in one session, no more than one of those files takes effect.

**Managed settings.** Sessions read `managed-settings.json` at the standard system path inside the runner image.

**What the snapshot omits.** The `projects/` directory is left out, and auto memory's default storage location sits beneath it. Memory files placed there never reach sessions, and their presence does not enable auto memory. Auto memory is off by default in self-hosted sessions other than Claude Tag sessions. Instructions meant to persist between sessions go in the `CLAUDE.md` of the runner image or the repository.